A DevOps lead relies on a script that stops Claude Code from running dangerous commands. He wants to put a logging layer around it but worries that the layer will swallow the script's verdict. His script is a hook, a shell command run on a session event, and hooks report outcomes through exit codes: 0 means success, 2 means a blocking error that prevents the action, and other codes are non-blocking errors. The example `log-wrapper.sh` in Anthropic's December 2025 article on configuring Claude Code hooks preserves that code. Its closing lines are:

```bash
echo "$INPUT" | "$1"
CODE=$?

echo "Exit: $CODE" >> "$LOG"
exit $CODE
```

Here `INPUT` holds the captured stdin, `$1` is the wrapped tool, and `LOG` is `~/.claude/hooks.log`. `CODE=$?` saves the tool's exit code, the next line logs it, and `exit $CODE` returns it as the wrapper's own.